The Claude API's Delete Workspace Member endpoint can be called with curl to remove a user from a workspace. The shell variables `$WORKSPACE_ID` and `$USER_ID` fill in the path, `-X DELETE` sets the method, and the API key in `$ANTHROPIC_API_KEY` is passed as a Bearer token in the `Authorization` header:

```bash
curl https://api.anthropic.com/v1/organizations/workspaces/$WORKSPACE_ID/members/$USER_ID \
    -X DELETE \
    -H 'anthropic-version: 2026-10-21' \
    -H "Authorization: Bearer $ANTHROPIC_API_KEY"
```